**We set up an MCP tunnel for a Claude Managed Agents prototype. If we move that feature to direct Messages API calls, is the tunnel useless?**

Keep it. An MCP tunnel on Claude Platform routes traffic to MCP servers running in your private network, and a Managed Agents session is just one way to use those servers. The same tunneled servers can be called from the Messages API instead. The tunnel's own requirements hold either way: your tunnel stack must be running inside your network and dialed in with the tunnel token, and an active CA certificate must be registered on the tunnel. MCP tunnels are in research preview, with access by request.